**I keep hearing about Descript's Underlord agent. Was that the first place Descript used Claude, or was there something earlier?**

There was something earlier. Descript first integrated Claude in mid-2024, before it built an agent, for structured AI workflows. These were features such as "Edit for clarity" and "Create clips," which ran through predetermined orchestration steps and used a large language model as an API call inside a fixed pipeline. According to Anthropic's Descript case study, Claude excelled in that mid-2024 integration at understanding the flow of content and at creating compelling clips from longer videos. Underlord, Descript's Claude-powered agent, came afterward.